An observability engineer downloads usage reports by hand and loads them into her team's dashboards, always after the fact. She wants each developer's Claude Code tokens and costs to show up in her own monitoring system as work happens. Her company also has some people on an Enterprise plan and others on Amazon Bedrock.

Claude Code's OpenTelemetry export is the fit. It is the only option that streams per-user token and cost metrics into an organization's own observability stack in near real time. It also works on every setup: Claude for Teams or Enterprise, the Claude Console, and the cloud providers Amazon Bedrock, Google Cloud's Agent Platform, and Microsoft Foundry. She can use it for both groups of developers. The cost figures are estimates, computed at list price by default.